Passing the handful of checks required before round 1 of a hill-climb does not mean an eval has been fully reviewed. Those checks, Step 0.5 of `/claude-api hillclimb`, are the mandatory slice of a longer list. A hand-written or inherited eval for a Claude-powered app, made outside `/claude-api build-eval`, still needs its cases, runner and grader examined against that complete list, which is the eval audit.